**Ending the confirmation limit for one tool**

Members of an Enterprise organization complain that they must approve every calendar booking Claude makes. Their admin, Aisha, has seen a notice about these tools.

The notice concerns 11 email-sending, calendar, automatic-reply and Teams messaging tools in Claude's Microsoft 365 connector, for which Team and Enterprise users can't choose Always allow, the setting that lets Claude act without asking. Aisha can set a tool such as `outlook_create_event` to Always allow in Review write tools, in Review tool restrictions, or on the Tools tab. The limit ends right away for that tool, and users can then choose Always allow. With several Microsoft 365 connectors, she saves it on each.

Users who chose Always allow in the past may find that choice active immediately, so Claude can stop asking them. Claude asks everyone else by default until they choose it. HIPAA-enabled organizations get no notice and can't end the limit this way.